# Worked Example: Tracking Champions with the Common Room Watchlist Skill

Suppose a seller wants to know which champions have changed jobs. The watchlist skill in the Common Room plugin directs Claude through the following sequence.

**Propose a champion set.** The candidates depend on what the workspace has:
- contacts tagged "Champion" or similar, with tags looked up through commonroom_list_objects, objectType Tag
- a Champion or Economic Buyer Spark persona
- contacts on closed-won opportunities, provided that Salesforce opportunities are mapped
- power users by product usage
- a segment that the seller names

In this example the workspace has a "Champion" tag, and the seller picks it.

**Offer to keep the list.** For a list defined by filters, the skill offers to save it with commonroom_create_segment so that it stays current and later runs begin there. The seller's approval is required, and an existing saved watchlist segment would be reused instead.

**Query for moves.** Contacts are filtered by the tag with `memberLabelId` and by `memberJobChangedAt` in the last 90 days. The properties `currentCompany`, `previousCompany` and `jobChangeDate` are requested explicitly, as they don't come back by default. A contact segment passed through `memberSegmentId` would also work, as long as it isn't defined by current company. The watched accounts are kept out of this filter, because a champion who has left no longer matches the former employer. Had there been no champion set, the skill would say that departures can't be found.

**Load company context only for fit.** None of these lookups needs company context, meaning what the seller's company sells and who it sells to (its ICP). Rating the fit of a champion's new company does. Claude then reads `Me.company` for the name, domains and summary. If that is empty, it tries an Organization lookup, then a web search, and asks the user once per session when neither helps.